**Our tunnel's CA certificate expired. Does Anthropic still accept a proxy certificate based on it?** Also, does Anthropic hold a copy of our keys? Claude Enterprise MCP tunnel.

An expired CA doesn't count. When it sets up the TLS session, Anthropic verifies your proxy's server certificate against the tunnel's certificate authority (CA) certificates, and it uses only those that aren't revoked or expired. A revoked CA is excluded in the same way. If a tunnel has no CA certificate at all, Anthropic doesn't connect to it. As for the keys, both the CA's private key and the server certificate's private key stay with you.